**Design note: moving model calls from Amazon Bedrock to Microsoft Foundry**

*Context.* A team runs a self-hosted Claude Managed Agents server with `inference.provider` set to `bedrock` and plans to switch it to `foundry`. One agent uses a model that is newer than the server's release. Agent definitions name models by Claude API ID and work unchanged under any provider that serves the model, so the agent itself needs no edit. The server's settings do.

*What changes.* The procedure for a newer model is tied to `inference.provider`. Under `bedrock`, as under `anthropic`, the server usually discovers the model in the provider's model list, and the team configured nothing for it. Under `foundry`, the model has to be added to `model_id_overrides`. The same rule would apply to `vertex`, the value for Claude Models on Google Cloud (Google managed).

*The identical-ID case.* The team's Foundry account uses the Claude API ID for this model. An override is still required, and it maps that ID to itself.

*What stays the same.* `system.message` events are off by default for a model newer than the server's release, whichever provider is selected. Switching providers doesn't enable them. They relate to `system_message_supported`, a setting in a model entry (the entry for one model in the server's settings), which should be reviewed before anyone turns the events on.

*Rollout.*
1. Put the Foundry configuration and the `model_id_overrides` addition in the settings file.
2. Give the server a Foundry API key or a Microsoft Entra ID identity.
3. Restart the servers, as any setting change requires. On Docker Compose, run `docker compose up -d` instead if step 2 changed `.env` or `docker-compose.yml`, because a restart doesn't reread those files.